**`watch` on `pods` in cma-dispatcher**

`watch` on `pods` is how Anthropic's `cma-dispatcher` sees that a worker has exited. The dispatcher gives each session of a CMA environment its own Kubernetes sandbox pod, which includes a `worker` container. The claim path's namespaced Role (`-claim-mode sandbox_claim`) lists the verb next to get and list on `pods`, in the core (`""`) API group.